Marisol built an interactive tide chart that appears inside Claude conversations for a sailing club. It works on members' laptops and on the web, but on iPhones the harbor photos never arrive and the chart data stays empty.

Her chart is an MCP App, an interface that Claude renders for a connector's tool call. When an MCP App loads on desktop and web but fails to fetch scripts, images, or API data on iOS, the thing to check is whether access is gated on the `Referer` header. Marisol should look in three places: her server, her CDN (content delivery network), and her WAF (web application firewall). WebKit on iOS omits `Referer` on cross-origin subresource requests, so a rule in any of the three that requires the header rejects iOS traffic while desktop and web keep working.